**`max_tokens: 0` versus `max_tokens: 1` for cache warming**

`max_tokens: 0` is the preferred way to warm the Claude Messages API prompt cache wherever the request allows it. It replaces the `max_tokens: 1` workaround that some applications send. With a zero budget the API produces no output, so the application has no single-token reply to throw away and is billed for no output tokens. The value also makes the intent of the request unambiguous.